**I assumed hooks in a Claude Code mod were read-only listeners that get notified. Can they change anything?**

They can. A hook, which is the event handler a mod registers with `on`, sits between an event and what Claude Code would do about it. From that position it has three options, and its use of the `next` argument (the next handler in line) picks among them:

- **Observe:** do some work and return `next(e)`, where `e` is the event, so nothing changes.
- **Rewrite:** call `next` with a modified copy of the event, so Claude Code acts on the changed version.
- **Answer:** return a result without calling `next`, so later mods and Claude Code's own behavior don't run.

A logging hook observes, a hook that trims a prompt rewrites, and a hook that refuses a tool call answers.